**The error output from `ant` clutters our build logs. Is there a way to trim it down?**

Yes. The Anthropic CLI has two global flags for error responses that mirror the ones for successful responses. `--format-error` works like `--format` and chooses how the error is printed. `--transform-error` works like `--transform` and applies a GJSON path, so only the part of the error you select is shown.

```sh
ant beta:agents retrieve --agent-id agent_01... --format json --format-error yaml
```

If your `--transform-error` path picks a string, adding `-r` (`--raw-output`) prints it without quotes. That unquoting of error strings needs `ant` 2.7.0 or later, so check which version your build machines run.